An in-house lawyer's company finished buying a smaller competitor last month. Her general counsel stops by and asks what legal work remains on the acquisition, and her notes are scattered across emails and spreadsheets.

The integration-management skill fits this request. It belongs to the corporate-legal (Corporate Counsel) plugin in Anthropic's GitHub repository anthropics/claude-for-legal, and it is a post-closing M&A integration tracker. It provides four things: a phased workplan, consent tracking, contract assignment at scale and weekly status reports.

The skill is meant to be used when someone says things like "post-closing", "consents outstanding", "contract assignment", "integration status" or "what's left on the deal", which matches the general counsel's question almost word for word. As with everything the plugin produces, its output is a draft for attorney review, not a legal conclusion.